Mentions in mrkdwn, Slack's markup syntax, are written by placing an ID in angle brackets. The `slack-messaging` skill of the partner-built Slack plugin (anthropics/knowledge-work-plugins) shows two forms:

```
<@U123456>
<#C123456>
```

The first mentions a user and holds a user ID after `@`. The second mentions a channel and holds a channel ID after `#`. Both IDs shown are examples.